Two separate approvals are needed before an agent in Claude Managed Agents (beta) can call a domain with a secret substituted from a vault. The environment has to allow the domain, which lets the agent reach it. The credential has to include the domain too, which lets the secret be used for it. Either `unrestricted` networking or an explicit host entry satisfies each level. The credential side is the `allowed_hosts` list under `networking`, and adding a domain there alone does not make the domain reachable.